Two values of `thinking:` in the Anthropic PHP SDK are refused with a 400 by Claude Opus 5.6, Claude Sonnet 5.6 and Claude Opus 5.5, models on which thinking is always on. The first is the disabled type, and no effort level makes it acceptable. The second is a thinking budget, a fixed token allowance for reasoning. Depth of thinking on these models is governed by the effort in `outputConfig:`, whose default is `medium`.

```php
// Both return a 400 on Opus 5.6, Sonnet 5.6 and Opus 5.5 (N is a token count)
thinking: ['type' => 'disabled'],
thinking: ['type' => 'enabled', 'budgetTokens' => N],
```